**`forceLoginMethod`**

`forceLoginMethod` is an Enterprise setting in Claude Code whose enforcement widened in version 2.1.212. Previously it was enforced just for the terminal. With that release it is also enforced for four other kinds of login: the VS Code extension, the SDK, `setup-token` and `install-github-app`. Terminal logins remain covered alongside these four.